To avoid having Claude process the same content on every call, a Claude API application can let one request store the content and let the requests after it reuse the stored version. The opening request performs a cache write, and each follow-up with identical content performs a cache read in place of fresh processing. This write-then-read behavior is what happens when prompt caching is enabled.